# Walkthrough: tracing four failures through a fast mode fallback function

This Python SDK function requests Claude fast mode (`speed="fast"`, a faster inference configuration) and switches to standard speed when rate limited.

```python
import anthropic

client = anthropic.Anthropic()


def create_message_with_fast_fallback(max_retries=0, max_attempts=3, **params):
    try:
        return client.with_options(max_retries=max_retries).messages.create(**params)
    except anthropic.RateLimitError:
        if params.get("speed") == "fast":
            del params["speed"]
            return create_message_with_fast_fallback(max_retries=max_retries, **params)
        raise
    except (
        anthropic.APIStatusError,
        anthropic.APIConnectionError,
    ) as error:
        if isinstance(error, anthropic.APIStatusError) and error.status_code < 500:
            raise
        if max_attempts > 1:
            return create_message_with_fast_fallback(
                max_retries=max_retries, max_attempts=max_attempts - 1, **params
            )
        raise
```

Suppose it is called with `model="claude-opus-5-5"` and `speed="fast"`.

**A rate limit on the fast call.** With `max_retries` at `0`, the SDK fails immediately. The function removes `speed` and tries again at standard speed.

**A rate limit on the standard call.** No `speed` key remains, so the exception reaches the caller.

**A status of 500 or above, or a connection error.** The same parameters are sent again while attempts remain, starting from `max_attempts=3`.

**A status such as 400.** Status errors below 500 are re-raised without a resend.

When porting the function, rename the retry option. TypeScript and PHP call it `maxRetries`, Java uses `.maxRetries()`, C# uses `MaxRetries`, Go uses `option.WithMaxRetries()`, and Rust uses `.max_retries()`.

Claude in Microsoft Foundry needs a different fallback step. There the deployment fixes the speed, so the second try goes to a deployment of the standard model.